**I assumed my agent definition controls how the sandbox is set up, but I can't find where. What am I missing?**

That job belongs to the environment. In Claude Managed Agents (beta), the agent holds the model, system prompt, tools, MCP servers and skills, while the environment is the configuration for where sessions run. The service provisions a sandbox when you send a user event to a session, and the environment configuration determines how the sandbox is built. This Python SDK example defines a cloud environment with limited networking and package managers allowed:

```python
from anthropic import Anthropic

client = Anthropic()

environment = client.beta.environments.create(
    name="quickstart-env",
    config={
        "type": "cloud",
        "networking": {"type": "limited", "allow_package_managers": True},
    },
)
```

Pass `environment.id` as `environment_id` when you create the session.